Tella is a tool for recording videos and sharing them. The kinds of video it is meant for include screen recordings, demos, tutorials and talking-head videos. In its listing in the Claude marketplace, Tella is described as "the easiest way to record and share great-looking videos." That listing presents the Tella connector, an integration through which a user can work on Tella videos by chatting with Claude.